# Late results in Claude's async tools

Async tools on the Claude Messages API let an application answer a slow custom tool call at once and deliver the outcome afterward. The immediate answer is a *running result*, a `tool_result` block with `status: "running"`. Each later `tool_result` block for the same call is a *late result*. The feature needs no beta header of its own, but the request must declare the wait tool in `tools`, and batch processing doesn't allow a `status` field on `tool_result` blocks.

A late result points back to its call through `tool_use_id` and travels in the application's next `user` message. When it is the final result, `status` is optional:

```json
{
  "type": "tool_result",
  "tool_use_id": "toolu_01",
  "content": "Job 12: 228 tests done. FAILED test_login"
}
```

The rest of that message depends on Claude's most recent response. If the response called tools, the late result joins the message that answers those calls. If the response ended the turn, the late result can make up the entire `user` message, except when that response was empty.

For `content`, running and late results obey the rules of any `tool_result` block, with one restriction: neither can hold `tool_reference` blocks. A tool that returns those blocks has to finish first, and the application then sends them in a single final result that is the call's first result.

Applications often put a job ID in the running result and repeat it in late results, which can help Claude match output to calls. The repeated ID doesn't change what the block is. A late result is still tool output, and the application handles it as untrusted.